**Coming from plain Claude API calls, I assumed a Managed Agents session was the first thing you create. Why does every example begin with an agent?**

In Claude Managed Agents, a session can't exist without an agent. The agent is a persisted object holding the model, system prompt, tools, MCP servers and skills. A session is a stateful interaction that refers to that agent by ID, so the agent has to exist first.

In the TypeScript SDK, call `client.beta.agents.create()` to get the agent, then pass its ID to `client.beta.sessions.create()`. You don't need a fresh agent for each conversation. Agents are reusable and versioned, so one agent can back many sessions.